# Code review: a hand-written browser use integration

This review covers an application that calls the Claude Messages API with the browser use tool and answers Claude's tool calls itself. Two JSON fragments were submitted, and both need changes.

**The tool declaration**

```json
{ "type": "browser_toolset_20260801", "name": "browser" }
```

Remove `name`. The browser toolset is declared with its type and no name: `{"type": "browser_toolset_20260801"}`. That one entry already brings in 27 member tools by default (the individual actions, including `screenshot`, `left_click`, `read_page`, and `navigate`), and four more can be added by enabling optional members.

**The result returned for `navigate`**

```json
{
  "type": "tool_result",
  "tool_use_id": "toolu_01NRLabsLyVHZPKxbKvkfSMn",
  "content": [
    { "type": "text", "text": "Navigated to https://example.com/docs" }
  ]
}
```

Two pieces are absent. Each result must echo `toolset_name` from the call it answers. A `navigate` result also reports the loaded tab in a `browser_state` block. The corrected version:

```json
{
  "type": "tool_result",
  "tool_use_id": "toolu_01NRLabsLyVHZPKxbKvkfSMn",
  "toolset_name": "browser",
  "content": [
    { "type": "text", "text": "Navigated to https://example.com/docs" },
    {
      "type": "browser_state",
      "tabs": [
        {
          "tab_id": "tab-1",
          "title": "Documentation",
          "url": "https://example.com/docs",
          "active": true
        }
      ]
    }
  ]
}
```

**Handling several calls**

A response that stops with `stop_reason: "tool_use"` can hold more than one `tool_use` block, each with a member in `name` and `"toolset_name": "browser"`. Make sure the application reads all of them and sends back one `tool_result` for every block, in a `user` message, using the matching `tool_use_id`.